Strict scoring per attempt means that a re-run cannot rescue a failed case in an eval of a Claude-powered app. If the first try fails and a later try passes, the case is marked as a fail. This is the default, and the person who owns the eval can deliberately choose another rule. The choice affects grades only: cost includes every attempt, failed or successful, under any scoring rule.